**We set a custom conversation retention period for chats. Cloud sessions are outside its reach, I take it?**

Only partly. The Compliance API for Claude Enterprise calls sessions like Cowork in the cloud "remote sessions", and their transcripts have no default retention period. The exception you need to plan for is a cloud session that Claude started from a chat. That session is deleted together with the chat, and it makes no difference if the deletion came from your custom conversation retention period expiring the chat.

In practice, your chat setting indirectly limits the life of chat-launched sessions. Once such a session is gone, the remote session endpoints stop returning it and its transcript can't be recovered through the Compliance API.